There is no point asking a customer five questions about a part the plant physically cannot make. If an RFQ calls for an entirely wrong process, falls outside the size envelope, or needs a certification the plant lacks, a no-bid recommendation with the specific reason comes first, ahead of any customer questions. That halt applies to the automated steps and not to the inquiry, which remains open for the estimator to override and carry on. These cases are called hard disqualifiers in the customer-inquiry-intake skill of the Claude for Manufacturing plugin.